Professor Adaeze Okonkwo runs a housing clinic and is answering setup questions for an AI assistant between classes. She types a filing deadline from memory and wonders whether a slip would go unnoticed.

The `cold-start-interview` skill in Anthropic's `legal-clinic` plugin (GitHub repository anthropics/claude-for-legal) addresses this. It tells Claude to sanity-check any rule citation, statute number, case name, deadline, threshold, jurisdiction or registration number the user states, when it is something Claude can check, before writing it into the configuration. If her answer conflicts with Claude's understanding, or with a document she pasted, Claude is to surface the conflict in this form:

> "You said the threshold is X; my understanding is Y — can you confirm which goes in the profile? `[premise flagged — verify]`"

The question goes back to her, and she confirms which version belongs in the clinic's profile.